Dxdocs is one of the items included in Dx Devextreme, the DevExpress plugin in the Claude marketplace. It connects to api.devexpress.com. Dxdocs appears in the plugin's "What's included" list ahead of the DevExtreme skills, which have names such as devextreme-app-setup, devextreme-button and devextreme-datagrid.